**Letting Claude decide on permissions in Claude Code**

Developers who want Claude Code to make permission decisions for them, while still having actions checked before they execute, have a dedicated mode for that purpose. Safeguards watch each action ahead of time, and Claude handles the approval decisions that would otherwise go to the user. Anthropic announced this permissions mode on March 24, 2026, and named it auto mode.